**`error.details.unsupported` is optional**

`error.details.unsupported` may accompany the 400 `thread_unsupported_request`, but it isn't always there. When present, it names the feature that can't be used with message threads, the Claude Messages API beta (header `message-threads-2026-08-12`) for server-held conversations, and removing that feature is one fix. The other fix is to send the request without the `thread` field. Choose the second whenever the `unsupported` value is one that your code doesn't recognize.